**Briefing: Maintaining Existing Code with the AWS Transform Plugin**

**Subject.** AWS Transform is a plugin for Claude that migrates, modernizes, and upgrades codebases to AWS. This briefing covers the features that apply to code a team already maintains, apart from moves between platforms.

**Finding and fixing problems.** The plugin includes a capability called continuous modernization analysis. It scans repositories for three kinds of finding: tech debt, security vulnerabilities, and upgrade opportunities. After the scan, the plugin remediates those findings directly, so analysis and repair are both part of the feature.

**Version upgrades.** Three languages are covered by the plugin's version upgrades: Java, Python, and Node.js. AWS SDK versions can be upgraded as well. These upgrades are offered in addition to the plugin's platform migrations, such as the move from SQL Server to Aurora.

**Order of work.** According to the plugin's marketplace listing, every transformation passes through the same phases in a strict sequence, written as assess → plan → transform → validate. Assessment precedes planning, the transformation itself is third, and validation comes last. The purpose that the listing gives for this fixed order is that nothing is skipped.

**Summary of scope.** For an existing codebase, AWS Transform can look for tech debt, vulnerabilities, and available upgrades, remediate what the scan finds, and raise Java, Python, Node.js, or AWS SDK versions.